A trailing `server_tool_use` block, the record of a call to a tool that Anthropic runs, can be the last item in a Claude API response that stops with `pause_turn`. In that position the tool may not have executed yet. The continuation request therefore has to include the same tools as the paused request: if the waiting tool is missing from it, the API returns a validation error.